A tech lead at a theater-supply wholesaler asks for repository links before approving a partner for an agent that will work through supplier portals. The developer has searched GitHub and found many similarly named projects.

For the browser and computer toolsets in Claude Platform's Python and TypeScript SDKs (beta), three partners have code on GitHub:

- **Browserbase:** its toolset is the `browserbase/claude-cua-toolset` repository.
- **Browser Use:** its quickstart is in `browser-use/browser-use`, under `examples/integrations/toolsets-for-claude`.
- **E2B:** its example is in `e2b-dev/e2b-cookbook`, under `examples/anthropic-computer-use-orangehrm-js`.

Each of these partners publishes a driver, the code that operates the browser or desktop, for the browser toolset, and E2B covers the computer toolset as well. If the team tries a driver on anything but a throwaway browser, it first needs a URL policy and a browser profile that isn't signed in to accounts it wouldn't hand to Claude.